**Q: If I understand the openshell-policy design in claude-quickstarts, a passing proof doesn't stop an agent from putting data into a request to a host it is allowed to reach. Correct?**

Correct. In openshell-policy, OpenShell's prover shows that a sandbox's policy stays inside a boundary, the signed ceiling on that kind of agent's network access. It says nothing about how allowed requests are used. Query strings, headers and bodies are all outside the proof. So is everything after a WebSocket upgrade: from that point NVIDIA OpenShell relays bytes uninspected and logs no further decisions. The architecture document lists what an agent does with access it legitimately holds among the things the design does not cover.